**Keeping solo work with Claude in Slack easy to hand off**

Some work is yours alone for now, such as a digest, a list of follow-ups or your own questions, yet a colleague may need to take it over. For that case, create a Slack channel whose only members are you and Claude. Visibility is limited to you and the people you invite. With Claude Tag (Claude in Slack), this one-person channel behaves as a team channel does, so the organization pays, an admin sets the connections (the tools Claude can reach), and memory accumulates as channel memory.